**Q: I'm new to administering Claude Code. If I push the telemetry-off setting to the whole team, will each person get a prompt they have to accept before it works?**

No prompt appears for this one. When managed settings, the settings an organization deploys to its developers, set `DISABLE_TELEMETRY` to `1`, Claude Code applies that value without showing the user the approval dialog. The setting looks like this:

```json
{
  "env": {
    "DISABLE_TELEMETRY": "1"
  }
}
```

What you do need to watch is reach. The value applies only to developers the policy reaches, and sessions that skip server-managed settings can still send telemetry unless you also deliver the variable through MDM or a managed settings file.